**Q: Our Claude directory server has a rank and a Used a tool number, but tool calls, error rate and latency are all blank. How can that be?**

Check which transport your users connect over. The beta metrics in the Claude developer portal come from two measurement points. Tool call totals, error rates and latency are measured at Anthropic's HTTP connector proxy. The **Used a tool** count and the directory rank are measured from the MCP message stream, which covers both the HTTP transport and the legacy WebSocket transport.

If users reach your MCP server only over legacy WebSocket, you get exactly the pattern you describe: a **Used a tool** count and a directory rank, with no tool call totals, error rates or latency data.